Claude Platform needs a display name and a full resource name to register a Google Cloud KMS key for customer-managed encryption keys (CMEK). The name goes in **Display name**, and the resource name is pasted into **Key resource name** before you click **Add**. Between the two, a provider prompt may appear: answer **Google Cloud KMS**, then **Continue**. The dialog also shows an **Organization label** that your key must have. It opens from **Add key** under **Encryption keys** in the Claude Console.